An interior-design web app written in TypeScript puts a style photo in a system-role message. With `@anthropic-ai/sdk` upgraded to v1, most of the project builds cleanly, but that one message fails to compile.

In v1, `MessageParam` is `UserMessageParam | AssistantMessageParam | SystemMessageParam`, and only the types changed. A literal that names its role type-checks as it always did:

```typescript
const message: Anthropic.MessageParam = { role: "user", content: "Hello, Claude" };
```

The system type is narrower than the other two. Its `content` is a string or text blocks, with `tool_addition` and `tool_removal` blocks also allowed in `beta`. An image block does not fit, so the photo has to come out of the system message.

In `beta`, the system type alone has `clear_at` and `output_config`, and its `content` is optional. As a result, `content` on a `BetaMessageParam` can be `undefined`.